The Writing Skills plugin in the Claude marketplace divides its 16 writing-style skills for AI agents into two kinds. Nine of them are what the listing calls measurable frameworks, a group that includes plain language and AP journalism. The remaining seven are character voices. Both kinds come as portable SKILL.md files.